**Q: What does `openWorldHint` on an MCP tool actually say, and what happens if I don't set it?**

It describes how far the tool's interactions reach. In the `ToolAnnotations` interface of the Model Context Protocol (MCP) specification, version 2026-07-28, `openWorldHint: true` indicates that the tool may interact with an "open world" of external entities. Setting it to `false` indicates that the tool's domain of interaction is closed.

Leaving it unset gives you the default, `true`. If your tool works only within a closed domain, as a memory tool does, declare that in the tool definition:

```json
"annotations": { "openWorldHint": false }
```

As with the other annotations, the value is a hint that is not guaranteed to reflect real behavior, and clients should never make tool use decisions from it when the server is untrusted.